**Reading the options table from a Claude latency sweep: what each status says**

A sweep over model, effort and thinking settings for a Claude API workload ends its quick first pass (a run on a subset of the eval) with a table of configurations. The statuses look alike and mean different things. "Noise" below is the gap between two runs of the current setup over the same tasks.

**"above your cost limit"** marks a configuration that ran. Its cost per task measured over the limit by more than the noise, so it gets no full pass. A measurement within the noise of the limit counts as within it. The limit covers the whole configuration: where the task runs subagents, their cost counts too, and their model and effort are searched as a separate axis in the same way as the main model's.

**"not tried: above your cost limit"** belongs to fast mode when it never entered the sweep, and the price beside it comes from the Fast Mode documentation. Fast mode does become a fourth axis when the limit admits it, when the user asked what it buys, or when it is paired with savings, such as a smaller model, that could hold total cost per task within the limit. The label appears where no such pairing is promising.

**A dropped row** is a clear loser of one of two kinds. Either its quality fell under the bar by more than the margin written in the decision rules, or another configuration beat it on seconds by more than the noise while it offered neither better quality nor lower cost. A slow row that is cheaper, or better, stays in.

**Every remaining row** proceeds to the full eval.